**Q: We keep our cutting data in an Autodesk Fusion tool library. I gather I can just point Claude for Manufacturing at it and skip the material table?**

You can. Cutting data in the `### Machining data` section of the plant profile is either the material table or a named Fusion tool library. When the library is where the plant keeps it, the profile records this line instead of the table:

```markdown
Fusion tool library: <name>
```

A plant that has neither is treated differently. Hours derived in Fusion then run on library defaults, which the `quote-build` skill treats as first-principles and labels as such.